A developer who wants working snippets to copy into their own project while building with Claude can find them on GitHub, alongside guides written for the same purpose. The snippets are meant to be lifted out and integrated into other code. This set of code and guides is called the Claude Cookbooks, and its repository is anthropics/claude-cookbooks.